**Tools in the Fiscal.ai connector**

The Fiscal.ai connector for Claude, which appears on the Claude marketplace under the tagline "Clean Public Equity Fundamental Data", provides two tools. Its listing names them as follows:

```
api_docs
execute_code
```

The first tool is `api_docs` and the second is `execute_code`. No other tools appear in the Fiscal.ai listing.